**Q: I'm pretty new to all this. My team keeps its work in RelativityOne workspaces, and I'm curious what the Relativity plugin for Claude offers for handling them. What should I look for?**

Five tools in the Relativity plugin for Claude handle RelativityOne workspaces and their templates. For viewing workspaces there are `relone_list_workspaces` and `relone_get_workspace`. To make a new workspace the plugin has `relone_create_workspace`, and for changing one it has `relone_edit_workspace`. The fifth, `relone_list_workspace_templates`, lists workspace templates. Managing workspaces is among the tasks that the plugin's Claude marketplace listing describes, and the listing also shows separate tools for workspace creation jobs and for the groups attached to workspaces.